**Timeline of a session: raising test coverage in a GitHub repository**

This illustrative timeline follows one Claude Managed Agents session and names the feature at work at each stage.

**Setup.** The developer defines an outcome, meaning a target result for the session with a rubric. Here the rubric says that every function in the billing module has a passing test. The repository is mounted in the session's sandbox through GitHub access.

**Exploring.** The agent finds source files with glob, locates untested functions with grep, and opens them with read. Those three belong to the agent toolset, whose other built-in tools are bash, write, edit, web fetch and web search.

**Delegating.** Multiagent orchestration lets the session's agent pass work to other agents as subagents or in workflows, and consult an advisor model. The agent gives the currency helpers to a subagent. That subagent works in a session thread, which the developer can list, stream, interrupt and archive.

**Waiting on a slow run.** The agent launches the full test suite with bash. The developer sends a message asking it to skip the deprecated functions. With async tools in Claude Managed Agents, the agent can respond and keep working while the tool call is still in progress.

**Checking.** A separate grader compares the work with the rubric. One function still lacks a test, so the target is not yet met. The grader's checking continues until it is.

**Delivering.** The agent uses the GitHub MCP server for the pull request that carries the new tests.